`NewToolRunnerStreaming()` creates the streaming variant of the tool runner in Anthropic's Go SDK for the Claude API. The tool runner is a beta helper that handles the tool use loop automatically, executing tools and continuing the conversation with Claude. A runner created this way is iterated with `AllStreaming()`, while the non-streaming runner comes from `NewToolRunner` and offers the `All()` iterator.